**Fact-check notes on a slide deck about coding-agent costs**

A colleague's draft cites Anthropic's internal agentic-coding benchmark (370 repository tasks, scored by the repositories' own tests, costs in USD per attempt). Four claims need changes.

**Slide 3: "Claude Sonnet 5.5 at `medium` effort is half price with little loss."** Only the price holds. On September 24, 2026, with one attempt per task, `medium` cost $0.16, about 48% of the cost at the default effort, `high`. The score was 62.7%, about 15 points lower.

**Slide 5: "At `medium`, Claude Opus 5.5 and Claude Fable 5.2 cost the same."** A shared effort label did not mean a shared price. Opus 5.5, for which `medium` is the default, cost under two thirds as much per attempt. Add a footnote that the Fable 5.2 number is a single run.

**Slide 6: "An advisor makes the executor cheaper."** Define the terms first: the executor does the work, and the advisor is a second model that it consults. With Claude Opus 5.5 at `high` as executor and Claude Fable 5.1 as advisor, the executor's share was $1.36, two cents below the $1.38 that Opus 5.5 cost alone at `high`. The consultations added $1.55 on top.

**Slide 7: "Claude Fable 5.1 alone beats Claude Opus 5.5."** These runs do not show that. The released Fable 5.1 at its default, `high`, solved 317 of 370 tasks (85.7%) on October 7, 2026, with one attempt each. Opus 5.5 at `medium` solved 86.6% of attempts, with five per task. State both attempt counts beside the scores.